**Is `BetaMessageContentAggregator` just a preview version of the regular one?**

*I spotted two similarly named classes in the Claude C# SDK. My guess is that the one starting with "Beta" is a newer edition I could opt into for my ordinary `client.Messages` streams. Correct?*

The "Beta" in the name points to the client that produces the stream. An aggregator collects stream events as you read them so that the SDK can build the final message, and the Claude API C# SDK pairs them like this:

- Streams made through `client.Beta.Messages` use `BetaMessageContentAggregator`.
- Streams made through the non-beta `client.Messages` use `MessageContentAggregator`.

Your code calls `client.Messages`, so keep `new MessageContentAggregator()`, pass it to `.CollectAsync(aggregator)` on the stream, and read `aggregator.Message()` after the loop. With either client, go over a stream only once, because each pass sends a new request.